A platform lead at a logistics firm is happy with the list of models his organization permits in Claude Code, with one exception. A particular model gave poor results on the team's own evaluation, and he wants it switched off. He was about to rewrite the whole permitted list just to carve out that one model.

The `deniedModels` managed setting makes the rewrite unnecessary. Claude Code 2.1.283, released on September 25, 2026, added it to block specific models, and the block holds even when `availableModels` (the managed list of permitted models) allows them.

He leaves `availableModels` as it is and names the unwanted model in `deniedModels` in the organization's managed settings. If a model is allowed by the first setting and named in the second, it is blocked.